**We've discovered our Azure tenant issues v1.0 tokens, but I drafted our Claude API federation config for v2.0. Do I have to redo all of it?**

Only four things change in Workload Identity Federation between Microsoft Entra v1.0 and v2.0 tokens: the issuer URL, the **Token issuer** selection in the Claude Console's **Connect workload** wizard, the audience, and the name of the client ID claim. For v1.0 those become `https://sts.windows.net/<TENANT_ID>/`, **v1 (sts.windows.net)**, the identifier URI passed as `resource`, and `appid` in place of `azp`. The `oid`, `sub` and `tid` claims hold identical values in both versions, so any matches your federation rule makes on those stay as they are.